In a back room of a community radio station, a shared machine asks Claude overnight to write blurbs for the next day's shows. It has no identity provider, it isn't the volunteer developer's own computer, and its secret is an old one linked to nobody.

That secret is a legacy workspace key, and Claude Platform has three replacements for it. Workload Identity Federation is for workloads with an identity provider. CLI sign-in is for code you run on your own computer. The station's machine matches neither, so the answer is a personal key or a service account key.

A personal key acts as the developer and stops working if he leaves the organization, which suits a tool that only he runs. The blurb job is unattended, so a service account key fits: one person leaving doesn't stop it. He asks an organization admin to create it.